An estimator at a sheet-metal shop is pricing a repeat job and wants to know how long each operation took last time. One column's name promises the duration in hours, and she is about to multiply it by the hourly labor rate.

That column would mislead her. The ERP connector file in the Claude for Manufacturing plugin warns that the `RunTimeHours` field in Infor M3, an ERP system, is not hours, and it bars skills from ever using it. Four other fields, returned by `PMS100MI_LstOperations`, are used in its place:

- `SetupTime`
- `RunTime`
- `UsedLaborSetupTime`
- `UsedLaborRunTime`

Skills read these in the time unit recorded for M3 under `### ERP scope` in the plant's profile. If no unit has been recorded there yet, the times are reported as read, with the unit unconfirmed, and are not costed.